**`anthropic.lib.environments.EnvironmentWorker` as a container entrypoint**

`EnvironmentWorker`, imported from `anthropic.lib.environments` in the Python SDK, forms the entrypoint of a per-session container for self-hosted Claude Managed Agents (beta). Its `handle_item()` services one already-claimed work item and runs as an asyncio task. The client gets no credential because the worker uses the work secret, forwarded as `ANTHROPIC_WORK_SECRET`. SIGINT and SIGTERM cancel the task, and the resulting `CancelledError` is suppressed.

```python
import asyncio, contextlib, signal
from anthropic import AsyncAnthropic
from anthropic.lib.environments import EnvironmentWorker


async def main() -> None:
    async with AsyncAnthropic() as client:
        task = asyncio.create_task(EnvironmentWorker(client, workdir="/workspace").handle_item())
        loop = asyncio.get_running_loop()
        for signum in (signal.SIGINT, signal.SIGTERM):
            loop.add_signal_handler(signum, task.cancel)
        with contextlib.suppress(asyncio.CancelledError):
            await task


asyncio.run(main())
```